**A correct remote answer is ignored by Claude Code**

On rare occasions a remote approver replies with the right format and the exact ID from the request, and the terminal dialog still doesn't close. To stop an answer meant for one prompt from approving a different one, Claude Code rejects any channel verdict whose ID has already appeared on an earlier prompt in the session. The fix is to respond at the local terminal. This is ID reuse, uncommon because each ID consists of five random letters. It affects permission relay in channels, a research preview that Team and Enterprise organizations have to enable.